**We installed the security-guidance plugin for Claude Code, so vulnerable code can't get committed anymore, right? Can we drop our other checks?**

Keep them. None of the plugin's three layers (the per-edit pattern check, the end-of-turn review, and the commit and push review) blocks a write or a commit. A finding reaches the Claude that is writing the code as an instruction, and Claude addresses it in the conversation. The review model can also miss issues.

Treat the plugin as one layer of defense in depth, meaning one of several overlapping protections, and not as a complete security solution. It reduces what reaches a pull request, while Code Review, which runs on pull requests, catches what does get there.